A newly created Claude Enterprise organization starts with Claude already able to look things up on the web and read linked pages, without an admin having to enable it. Anthropic's December 16, 2026 changelog entry describes this default and says it leaves out K-12 program organizations as well as organizations with HIPAA or CMEK. The feature that comes switched on is web search.